To test a settings viewer for a franchise restaurant chain, a developer sends three requests: a real ID from outside the chain, a typo that is not even a proper identifier, and a valid branch ID. All three answers have the same form, and she wonders whether her test harness is faulty.

The harness is fine. In the Claude Compliance API, `GET /v1/compliance/organizations/{organization_id}/settings` returns a 404 `not_found_error` in three cases: the `organization_id` is not among the organizations the key covers, it is not a valid UUID, or the settings endpoint is not enabled for the parent organization.

```text
organization `91012d09-e48b-438e-a489-1bebfd8fa6f9` not found in this organization's hierarchy
```

The body is the same in all three cases on purpose, so that a 404 never reveals whether an organization exists. Her viewer cannot learn the cause by parsing this response.